**`parent_thread_id` on a session thread**

`parent_thread_id` is a string-or-null field on the Managed Agents session thread object (`BetaManagedAgentsSessionThread`) in the Claude API's beta sessions endpoints. It names the thread that spawned this one. A session thread is an execution thread within a session, and every session has one primary thread along with zero or more child threads. For the primary thread the field is null:

```json
"parent_thread_id": null
```